Two questions come up when checking a credential that Claude Tag holds for an external tool: which hosts receive it, and where it applies. An admin can answer both from the page of the connector, the object that gives Claude its own account in that tool for Slack work. The hosts appear beside each credential in the table named **Access from**, and the places where the credential applies appear in that table's **Used at** column.